Per-app permissions and the app blocklist control which applications Claude can reach through computer use, the beta feature (Pro, Max, and Ultra plans, Claude Desktop for macOS and Windows) that operates the screen in Claude Cowork and Claude Code. Claude asks before accessing each application, and the user must approve a prompt before Claude can interact with it. Some sensitive apps, namely investment and trading platforms and cryptocurrency, are blocked by default. Any request from Claude to use an app that the user added to the blocklist is automatically denied.